The `/credentials` path under `https://api.anthropic.com/v1/organizations/claude_tag/bundles/{bundle_id}` is where a Claude Tag Bundle's credentials are managed. On the collection, `POST /credentials` adds one and returns it, and `GET /credentials` returns a paginated list. On a single item, `GET /credentials/{credential_id}` fetches it, `POST /credentials/{credential_id}` updates it and returns it, and `DELETE /credentials/{credential_id}` deletes it and returns its ID in `bundle_credential_id`. These endpoints are part of the Claude Tag API, a beta available to Claude Enterprise organizations only.